Accruing a period's compensation cost involves more than salary. Employer-side taxes and benefits, namely FICA, FUTA, health and 401k match, belong in the accrual, and a PTO/vacation liability is tracked where policy or jurisdiction requires one. Bonuses are accrued according to the plan's terms, including target amounts, performance metrics and payout timing. Salary itself is worked out by comparing working days in the period with the pay period. Anthropic's finance plugin gives this payroll accrual advice in its `journal-entry-prep` skill.